A developer building a lab-inventory assistant is writing one request helper for raw HTTP calls to Claude Platform. It will create agents and sessions, upload spreadsheets and register custom skills. She is trying to work out which beta flag the upload and skill calls require.

They require none. The Claude Files API (`/v1/files`) and the Claude Skills API (`/v1/skills`) are out of beta and need no `anthropic-beta` header. Managed Agents endpoints differ: calls for agents, environments, sessions, vaults, deployments and deployment runs need `anthropic-beta: managed-agents-2026-04-01`, and memory store calls use `agent-memory-2026-07-22` instead. Her helper can therefore pick the header by path and leave it off for files and skills. Every request still carries an `anthropic-version` header, for example `2026-10-21`, and an API key in `x-api-key` or as `Authorization: Bearer <key>`.